**How can someone tell which button is selected in a Claude Code mod's pane?**

The `Button` that has the keyboard focus draws in inverse video. Users move the focus between a mod's controls with Tab. Consider a pane holding these three buttons, where `noop` stands in for real callbacks:

```javascript
const noop = () => {}

Box({
  flexDirection: 'column',
  children: [
    Button({ key: 'save', label: 'Save', onPress: noop }),
    Button({ key: 'next', label: 'Next', hotkey: 'n', plain: true, onPress: noop }),
    Button({ key: 'skip', label: 'Skip', dimColor: true, onPress: noop }),
  ],
})
```

After the user presses Tab twice, the second button, `n: Next`, appears in inverse video. A Claude Code mod requests keyboard focus for its pane by opening it with `focus: true`.